MCPJam is a listing in the Claude marketplace that connects Claude to a user's MCPJam projects. Its purpose is to let that user test and improve MCP (Model Context Protocol) servers from inside Claude. The listing sums itself up in one line: "Test MCP servers, manage evaluation suites, and investigate test results from Claude." An MCPJam account and access to a project are required to use it.